The day after updating Xcode on her Mac, an ecologist asks Claude to rerun an analysis in the Claude Science desktop app. Some of Claude's tools can't start, and the error mentions the Xcode license.

The block comes from macOS, which won't run the Python that comes with Apple's developer tools until that license is accepted. The error usually shows up right after an Xcode update. She has two ways to accept: open Xcode and agree to the license with an administrator account, or run this in Terminal:

```bash
sudo xcodebuild -license accept
```

Then she asks Claude to try again. This applies to the standalone Claude Science app on macOS, which has closed (access ended December 16, 2026, or January 8, 2027 for Enterprise). Claude Science is now in Claude.